**Q: Our nightly job checks buckets for about 25 customers on Enterprise Frontier Safeguards. Can one filtered Admin API call cover all of them plus our own storage?**

Not with one filter. `GET /v1/organizations/external_storage`, which lists the buckets that the Claude Admin API calls External Storage, takes at most 10 IDs in its `user_profile_ids[]` query parameter. Twenty-five customers therefore need at least three filtered calls, for example two groups of 10 and one group of 5.

Your own storage is matched differently. An empty entry in `user_profile_ids[]` matches storage that your organization holds itself. Add one when you want those buckets in the results, and watch for stray blank values in the list you build, since they would match your storage too.